A broker sends Tomás, an acquisitions associate, a mixed folder for a shopping center. The tenant list is in Excel, the operating statement is a PDF, and the rest consists of the sales package, the lender's agreement and a stack of leases. He wonders whether one tool can read all of it.

CREparser Deal Review, a connector in the Claude marketplace, reads the documents behind a commercial real estate deal, according to its listing. It takes rent rolls and T12 operating statements as PDF, Excel or CSV, so his Excel rent roll and his PDF statement both arrive in formats the listing names. It also reads offering memoranda, loan agreements and leases, which covers the remainder of the folder. The listing attaches the three file formats specifically to rent rolls and T12 operating statements.